The example text for Section 10.1.4 of the FDA/NIH clinical protocol template, part of Anthropic's clinical-trial-protocol skill, describes a two-stage path for study data. Data collected for the study are analyzed and stored at a Data Coordinating Center that the writer names. After the study is completed, the de-identified, archived data are transmitted to and stored at a named Data Repository for use by other researchers, including those outside the study. Permission for that transfer is included in the informed consent. The text is a guide to be customized.